A café owner who also sells beans online sees sales in her till, her web shop, her card processor and her books. She once added the four figures and got a month far larger than the one she actually had.

The double-count rule in the business-pulse skill, part of Anthropic's Small Business plugin, addresses this. Revenue can appear in four places: the ledger, a processor, a storefront and a POS (point-of-sale system). The skill tells Claude to pick one revenue source and say which. Summing them inflates the number, sometimes by more than double, and an owner who spots that stops trusting the whole report, which the skill calls the pulse.

The skill's example of a labeled revenue line is:

```
Revenue — AUD 43,200 MTD (source: Xero; Shopify used for product mix)
```

MTD means month to date.